**Defining a type for what comes back after a refusal**

Aiko is building an admin dashboard for a university lab. After her code rejects someone's request for a higher spending cap, she wants to show the outcome on screen, and she needs to know which fields the response holds.

Deny Spend Limit Increase Request, in the Claude API's beta organization API, returns a `BetaSpendLimitIncreaseRequest` object with ten fields:

- `type`, with the value `"spend_limit_increase_request"`
- `id`, a string
- `actor`, the party who submitted the request
- `created_at`, a date-time string
- `period`
- `resolution`
- `resolved_at`
- `resolved_by`
- `spend_summary`
- `status`

Four of them can be null: `resolution`, `resolved_at`, `resolved_by` and `spend_summary`. Aiko's dashboard shows the requester from `actor` and the submission time from `created_at`, and it allows for nulls in those four fields.